**Q: With the Linear × Claude Managed Agents bridge, the issue shows "Thinking…" and then no reply ever comes. How can I tell which part broke?**

Look at ngrok's request log to see what reached the bridge:

```bash
curl localhost:4040/api/requests/http
```

The quickstart's setup guide in anthropics/claude-quickstarts describes three cases. If there is no POST to `/managed-agents/webhook`, the endpoint Anthropic calls when a session goes idle, then either the Anthropic workspace doesn't match or the endpoint wasn't saved. If the POST arrives and is answered with 401, the signing key is mismatched. If the bridge's log shows `could not post to linear=…`, the message itself names the cause. Usually it is a missing entry in `.linear-tokens.json`, which you fix by reinstalling at `/oauth/authorize`.